Release jobs on the main branch get Claude API tokens, but Fatima's jobs on other branches of the same repository do not. She had entered the start of the subject string and expected everything beginning with it to be accepted.

In a Claude API federation rule, `match.subject_prefix` is compared with the `sub` claim of the verified JWT. Despite the name, the comparison is exact unless the value ends with `*`; only then is it a prefix match. The field holds up to 1024 characters. This value accepts one exact subject:

```json
{"subject_prefix": "repo:my-org/my-repo:ref:refs/heads/main"}
```

To accept every subject that starts with her repository's path, Fatima ends the value with an asterisk:

```json
{"subject_prefix": "repo:my-org/my-repo:*"}
```

A wildcard-only value like `*` does not satisfy the rule's requirement for at least one real matcher.